**`thinking` settings restrict valid effort levels**

The `thinking` setting in a Claude API request affects which values of `output_config.effort` the model accepts. With some `thinking` settings, the top effort levels are rejected with a 400 error. A model's list of effort levels is therefore not enough to plan an effort sweep, meaning a comparison of cost and quality across levels. Check the levels against the particular model and the `thinking` setting that the application's code actually sends, and include only the accepted ones.